**Quick check before our architecture review: who has partnered with Anthropic to take OTel traces from Claude?**

Nineteen platforms are partners for OpenTelemetry (OTel) traces from the Claude API and the Anthropic SDK:

- Splunk, Snowflake, Sentry, Raindrop and Pydantic Logfire
- PostHog, New Relic, Mixpanel, LangSmith and Langfuse
- Honeycomb, Grafana Cloud, Elastic, Dynatrace and Datadog
- Databricks, Braintrust, Arize AI and Amazon CloudWatch Omni

For your review, note that the nineteen aren't the only allowed destinations. Traces of Messages API requests, tool uses and Managed Agents sessions can be sent to any platform that accepts the OpenTelemetry Protocol (OTLP), whether or not it appears above.